An agent whose words are rewritten by another agent before the user sees them does not count as talking to the user in Anthropic's single-agent-loop-kit inventory; only unrewritten output earns `yes` under `talks_to_user`. Prompt size is estimated in tokens by dividing characters by four, and output is marked `structured` or `free_text` under `returns`. An agent that takes over the conversation is recorded as `handoff`, one that returns to its caller as `tool_call`, one with a fixed position in a sequence as `pipeline`, and the router or main agent as `entry`, all in the `invoked_by` column.